Successfully registering an AWS KMS key on Claude Platform on AWS doesn't show that its key policy is right. The check comes later, when the key is attached to a workspace and an encrypt/decrypt round validates it implicitly; there is no standalone validation step. Both actions for customer-managed encryption keys (CMEK), registering and attaching, happen in the Claude Console, and external key endpoints authorized through IAM actions are available as well.